**Q: I wrote one Claude Approvals rule saying PRs over 50 files need two reviewers. Is that enough, or do I have to handle the small ones too?**

A: Handle them too. A rule with an `if` key applies only while its condition is true. Whenever you give a rule in `.claude/approvals.yml` an `if`, add a second rule for the same files that has a `verdict` key and no `if` key. That one still applies when the condition is false.

```yaml
# in .claude/approvals.yml, under rules
  - purpose: "A large change takes two people."
    paths: ["src/**"]
    if: "pr/files_changed > 50"
    verdict: { claude: comments, seats: 2 }
  - purpose: "Every change takes one person."
    paths: ["src/**"]
    verdict: { claude: comments, seats: 1 }
```

With this pair on `src/**`, a pull request that changes more than 50 files takes two people, and a smaller one takes one.